The line on Tomás's cost chart doubles back on itself. He sorted each model's points from cheapest to most expensive, and in his run the medium-effort point happened to cost less than the low-effort one. The eval-audit-and-sweep skill in Anthropic's anthropics/cwc-workshops repository says to connect a model's points in effort order (low, medium, high) rather than x-value order. Effort is the `output_config.effort` setting varied in the sweep. Otherwise, the skill explains, the line zigzags whenever cost or tokens aren't monotone in effort. Its example matplotlib skeleton, meant to be adapted, sorts by effort before drawing:

```python
        pts = sorted(cells_for(model, thinking), key=lambda r: EFFORT_ORDER[r.effort])
        xs, ys = [p.x for p in pts], [p.pass_rate for p in pts]
        ax.plot(xs, ys, LINESTYLE[thinking], color=COLORS[model],
                label=f"{model}, thinking {thinking}")
```